**Always guessing the most common label**

To learn whether a grader hands out credit too easily, give it work that deserves none. In an eval of a Claude-based ticket classifier, that might mean answering every case with the majority class; a constant answer or empty output serves the same purpose. If such input goes through the full pipeline without failing, the grader is too lenient. The input is known as a null baseline. Combined with an oracle run on known-good answers, it takes only minutes and catches most wiring bugs ahead of a full pass.